Nadia supervises outsourced developers at a retailer. She listed two tools she was happy for them to use in Claude Code, expecting the list to lock out everything else, and then saw that fetching web pages was still possible.

She is working with Claude apps gateway managed policies, which live under `managed.policies` in `gateway.yaml`. Each has a `match`, such as a group or `{}` for the catch-all, and a `cli` block with keys such as `availableModels`, `permissions` and `env`. In `permissions`, `allow` only auto-approves the listed tools and doesn't block the rest. Restricting a tool takes a `deny` rule:

```yaml
managed:
  policies:
    - match: { groups: [contractors] }
      cli:
        availableModels: [claude-haiku-4-5]
        permissions:
          allow: [Read, Grep]
          deny: ["WebFetch"]
    - match: {}
      cli:
        env: { HTTP_PROXY: http://proxy.example.com:8080 }
```

With this policy, `Read` and `Grep` are auto-approved for Nadia's contractors and `WebFetch` is denied.